A property-management company runs two assistants: a maintenance agent built on the Claude Agent SDK, and a tenant chat whose backend assembles every request by hand. The team wants to know which one needs an audit before adopting Claude Fable 5.2.

The deciding question is who manages the conversation history. Claude Fable 5.2 runs a prefix check on each request, returning a 400 error when thinking blocks come back after `system`, `tools` or earlier messages were changed. Nothing changes if Claude Code, claude.ai, Claude Managed Agents or the Claude Agent SDK manages the history, so the maintenance agent is unaffected. The tenant chat builds its own `messages` array, so what it alters between requests needs review.

Open tenant threads begun on Claude Fable 5.1 or Claude Opus 5.5 can continue on Claude Fable 5.2. Any thread whose `system`, `tools` or earlier messages were changed can get the 400 error.